**Interview practice: designing a messaging bot on the Claude API in Python**

*Prompt.* People using a messaging app often send two short texts before the bot replies. Describe how a Python bot built on the Claude Messages API should handle state.

*A strong answer starts with storage.* The API keeps no state between requests, so the bot owns the transcript and transmits all of it every time. The candidate should add the exception: with a message thread, the full history is not resent.

*It separates fixed settings from growing data.* In the `ConversationManager` pattern for the Anthropic Python SDK, the constructor receives the model and system prompt once:

```python
def __init__(self, client: anthropic.Anthropic, model: str, system: str = None):
    self.client = client
    self.model = model
    self.system = system
    self.messages = []
```

Each request then passes `model=self.model`, `system=self.system` and `messages=self.messages`. Only the last of these gets longer.

*It handles the double text without extra machinery.* Back-to-back messages from one role are legal:

```python
client.messages.create(
    model="claude-opus-5-6",
    max_tokens=1024,
    messages=[
        {"role": "user", "content": "I need a dinner idea."},
        {"role": "user", "content": "Something with lentils."},
    ],
)
```

The API reads the pair as a single user turn. Two `assistant` entries in a row are combined the same way.

*Follow-up: what other role rules apply?* There are two more. The first entry in `messages` must have the `user` role, so a transcript cannot begin with the bot's greeting as an `assistant` message. And `role: "system"` entries may appear mid-conversation, on supporting models only.